A publisher of equipment manuals generates very long drafts overnight. Because one synchronous Messages API response from Claude Opus 4.7 tops out at 128K tokens, the developer stitches several responses together with a fragile script.

The Message Batches API offers a higher ceiling in beta. With this beta header, a batch request can produce up to 300k output tokens:

```
output-300k-2026-03-24
```

The header works with Claude Opus 5.5, Claude Opus 5, Claude Sonnet 5.5, Claude Sonnet 5, Claude Haiku 5.5, Claude Opus 4.8, Claude Opus 4.7, Claude Opus 4.6, and Claude Sonnet 4.6. The developer submits the drafts as batch requests with the header included. The 300k limit belongs to the Message Batches API, so synchronous calls to Claude Opus 4.7 stay at 128K.